**Project, location, key ring and key in one string**

Whoever adds a Google Cloud KMS key in Claude for customer-managed encryption keys (CMEK) needs a single string that spells out the project, location, key ring and key:

```text
projects/<your-project-id>/locations/<region>/keyRings/<your-keyring-name>/cryptoKeys/<your-key-name>
```

On the key ring details page, the key's **Actions** menu copies it through **Copy resource name**. From a shell, `gcloud kms keys describe <your-key-name> --project=<your-project-id> --location=<region> --keyring=<your-keyring-name> --format="value(name)"` prints it. This string is the key's full resource name.